`tools/registry.py` holds the tool contracts of the merchant agent, the Claude-based back-office agent in anthropics/commerce-agents. It belongs to the `merchant_agent` package and keeps the contracts in a fixed order. The `run_analysis` tool is conditional: it is added when `enable_analysis` is set. A neighbouring module, `tools/presentation.py`, holds the payload schemas for the three built-in presentation tools, although chips are kept in `commerce_common` instead.